**I want to look over Claude's edits visually instead of reading diffs in a terminal. Is there a version of Claude Code for that?**

Yes, Claude Code Desktop is built for that. It runs the same engine as the command-line version behind a graphical interface, and it provides visual diff review, so you inspect changes in a diff viewer. Desktop also supports parallel sessions, which lets you keep several pieces of work going side by side, and it offers computer use if your plan supports it. The tradeoff is that scripting and the Agent SDK are available only in the CLI. You can use both on one project, because local sessions in Desktop and the CLI read the same settings, `CLAUDE.md`, and `.mcp.json` files.